"Where did 91% come from?" asks the operations manager of a ferry line, reviewing a proposed update to the Claude-powered timetable assistant. The developer scrolls back through a long conversation with his coding agent and cannot find the calculation.

Eval hill-climbing, the practice of improving a Claude app in rounds against a fixed eval, does not count chat history as part of the record. Each climb has a flow directory, `.claude/hillclimb/<flow>/`, holding `report.html`, `narrative.md` and the `vN/` files for each variant. Those files alone must let someone verify every number behind the recommended variant.

Any metric that influences the choice therefore has to appear on the result rows, in the status table and in the report before the call is made. If the 91% was computed only in conversation, the recommendation waits until that metric is in the flow directory.